**First time scheduling a Claude agent, and two fields came back `null`. Should I worry that creation half-failed?**

If they are `paused_reason` and `last_run_at`, that matches the example response for a newly created scheduled deployment in Claude Managed Agents (beta):

```json
{
  "id": "depl_01xyz",
  "status": "active",
  "paused_reason": null,
  "schedule": {
    "type": "cron",
    "expression": "0 20 * * 5",
    "timezone": "America/New_York",
    "last_run_at": null,
    "upcoming_runs_at": [
      "2026-05-09T00:00:00Z",
      "2026-05-16T00:00:00Z",
      "2026-05-23T00:00:00Z"
    ]
  }
}
```

The object has its own `id`, and its `status` is `"active"` even with both fields at `null`. The `schedule` repeats the `type`, `expression` and `timezone` that you sent. Compare those with your request, and check `upcoming_runs_at` for the next fire times.